**Comparison: translating a listing and translating a buyer's message**

Two of the skills in the Translate Listings for Etsy plugin carry "translate" in their names but work on different text. A skill here is one named task within the plugin, which is found in the Claude marketplace.

| | translate-listing | translate-buyer-messages |
|---|---|---|
| Text it starts from | An Etsy listing | An Etsy buyer's message or order note |
| What it produces | Title, description and 13 tags in translation | A translation, plus a written reply |
| Language | One or more languages | The reply is in the buyer's language |
| Meant for | A seller who asks to translate a listing | A seller who gets a message, question, personalization text or complaint in another language |

With translate-listing, the title, description and 13 tags are written the way buyers in the chosen language search, and the same listing can go into more than one language. With translate-buyer-messages, the work starts from something that a buyer wrote. The skill translates that message or order note, and it also writes an answer in the language of the buyer.

These two are among the five skills that Translate Listings for Etsy includes. The other three are choose-languages, review-translation and translate-many-listings. Alongside the skills, the plugin includes the Makebox connector, which connects to mcp.makebox.ai.